Payroll-prep, a skill in Anthropic's small-business plugin, carries a specific warning about QuickBooks Payroll data: a single person can have many pay rates on record, with zero hours on most of them. Because of that, the skill tells Claude not to read a pay rate without checking the hours against it. The rate and the hours recorded under it have to be looked at together when Claude prepares the run.